**Q: Building my own BLE device for Claude on the desktop. My read of claude-desktop-buddy is that I should code against REFERENCE.md and treat the firmware as just an example. Correct?**

Yes. The CONTRIBUTING.md of Anthropic's repository anthropics/claude-desktop-buddy describes the BLE (Bluetooth Low Energy) protocol as the stable surface. In its words, "`REFERENCE.md` is the contract, this firmware is just one way to honor it."

The README makes the same point for people building their own device: you don't need any of the code in the repository. It directs you to `REFERENCE.md` for the wire protocol, which covers the Nordic UART Service UUIDs, the JSON schemas and the folder push transport. The ESP32 desk pet firmware is a single worked example of a device that speaks that protocol.